# Troubleshooting: a Claude Desktop on 3P export produces no file

Claude Desktop on third-party (3P) keeps conversations on the device. An export saves them to a zip file that the user imports on a new device. These entries cover exports that never start or never finish.

**Settings has no Import & export page, or the page has no Export… button.** Export and import are both off by default. Ask your administrator to turn them on.

**"This export is over the import limit of 20 GB or 5,000,000 files."** The fix depends on what the dialog offers:

1. If you see **Shorten date range**, click it, select a shorter range, and click **Export**.
2. If you don't see it, delete sessions from the last 30 days that you no longer need, then export again.

Take care with the second path. Deleting a chat also deletes the live artifacts, designs, and slide decks made in that chat. Before you delete anything, save a copy of each live artifact, design, or deck that you need, on the old device.

Both paths leave sessions out of the move. To bring all your sessions, ask your administrator to copy your data, which means copying your application-data directory and related folders to the same paths on the new device.

**The export stopped before it finished, and no file was saved.** Click **Try again**. A second stop is the point to ask your administrator for a copy of your data.

Your data stays on the old device, so keep that device until the move is finished.